Workloads that had thinking disabled on Claude Opus 5 gain thinking when they move to Claude Fable 5.2, and two pieces of code feel it. Response parsing is one: `thinking` blocks arrive ahead of the text, so pick blocks by `type` and drop positional access such as `content[0].text`. The output limit is the other. Thinking and response text both count toward the same limit, so reconsider the number set in `max_tokens`.